A game studio's tools programmer wrote an agent on Claude that works through bug reports one after another. To stay safe, he restarts it by hand after a fixed number of steps, because he fears the conversation will grow too large to continue.

His worry concerns the context window, the limited space where Claude holds the conversation; each turn adds more tokens to it. The Claude Academy course on giving Claude the right context teaches how to keep an agent going through many turns without running out of room there.

The agent lessons assume he knows tool calls and the agent loop, which Claude Platform 101 teaches. They use the Messages API, where he writes the loop himself. The other way to build, Claude Managed Agents (in beta), runs the loop for him and has compaction built in.